**`credentials().create` with the Slack MCP server, in full**

`credentials().create(vault.id(), params)` stores a credential in a Claude Managed Agents vault (beta), which holds MCP server authentication. For Slack's MCP server, the Anthropic Java SDK call sets `auth` to a `BetaManagedAgentsMcpOAuthCreateParams` containing the server URL, access token, expiry and refresh settings.

```java
var credential = client.beta().vaults().credentials().create(vault.id(),
    CredentialCreateParams.builder()
        .displayName("Alice's Slack")
        .auth(BetaManagedAgentsMcpOAuthCreateParams.builder()
            .mcpServerUrl("https://mcp.slack.com/mcp")
            .accessToken("xoxp-...")
            .expiresAt(OffsetDateTime.parse("2026-04-15T00:00:00Z"))
            .refresh(BetaManagedAgentsMcpOAuthRefreshParams.builder()
                .tokenEndpoint("https://slack.com/api/oauth.v2.access")
                .clientId("1234567890.0987654321")
                .scope("channels:read chat:write")
                .refreshToken("xoxe-1-...")
                .clientSecretPostTokenEndpointAuth("abc123...")
                .build())
            .build())
        .build());
```